**How do I get my tab's sound to go along with a screen share in the Zoom Video SDK for Web? People see the picture but I want them to hear it too.**

Pass `audio: true` in the options object of `startShareScreen`. That option shares system or tab audio along with the screen. The first argument is the canvas that renders the share preview, and `stream` is the media stream returned by `client.getMediaStream()`.

```javascript
const stream = client.getMediaStream();

await stream.startShareScreen(canvas, {
  audio: true,
});
```

The screen-share guide in the partner-built Zoom plugin (in the anthropics/knowledge-work-plugins repository) adds a warning: browsers require a user gesture, meaning user interaction, before audio can be shared. Its complete example starts sharing from a button's `onclick` handler.